**Finding the Accessibility permission on macOS 27.0, 27.1, or 27.2**

Computer use in the Claude Code CLI, a public beta for Team and Enterprise and also offered on Pro, Max, and Ultra, asks for the macOS Accessibility permission so that Claude can scroll, click, and type in apps. A user whose Mac runs a version from macOS 27.0 through 27.2 should search System Settings for a different label. On those versions, the permission appears as **Device Control and Data Access**.